# Worked example: Priya stops retyping her review instructions

Priya uses Claude Code daily. Looking back over a week of sessions, she notices that she opened every pull request review by describing how she wanted the feedback structured, and that she restated her commit message format before nearly every commit.

**Spotting the pattern.** The rule of thumb for Claude Code is that an explanation given to Claude repeatedly ought to become a skill. A skill is a markdown file, `SKILL.md`, that teaches Claude how to do something once, after which Claude applies that knowledge automatically wherever it is relevant. Priya has two candidates, and she starts with reviews.

**Writing it once.** She creates a skill named `pr-review`, describes it as reviewing pull requests for code quality, and writes out the feedback structure she used to type by hand.

**Morning: debugging.** Priya asks Claude Code to help trace a failing test. Only the name and description of `pr-review` are loaded at this point. The review instructions themselves stay out of the context window, since they have no bearing on the bug.

**Afternoon: a review.** She writes, "Please review this PR." There is no command to enter. A slash command would have required her to type it explicitly, but the skill is applied because Claude recognizes a review request. Its instructions load at that moment, and Priya does not have to describe her feedback structure again.

**Next step.** The commit message format passes the same test, so she writes a second skill for it.